A logistics startup's operations bot writes channel posts on request, and it knows from the duty roster who will read them. One draft needs to be very short without making every later draft short too.

A turn-scoped system message handles this: Claude receives it until the next user message appears, after which it costs no input tokens. The feature is in beta. With Anthropic's Python SDK and Claude Opus 5.6, call the beta Messages endpoint, put the reminder right after the user turn, and list the beta header in `betas`:

```python
client = anthropic.Anthropic()

response = client.beta.messages.create(
    model="claude-opus-5-6",
    max_tokens=4096,
    messages=[
        {
            "role": "user",
            "content": "Draft a short status update on the database migration for the team channel.",
        },
        {
            "role": "system",
            "clear_at": "next_user_message",
            "content": "The reader is on call: keep this reply under 50 words.",
        },
    ],
    betas=["mid-conversation-system-clear-at-2026-08-21"],
)

for block in response.content:
    if block.type == "text":
        print(block.text)
```

The final loop prints only blocks whose `type` is `"text"`.